**Briefing: outside processing in a Claude for Manufacturing quote**

*What the line covers.* In the cost buildup of the plugin's quote-build skill, outside processing is heat treat, plating or coating done by a vendor. The line cites the vendor's price with its date and notes the lead time that the vendor step adds. Lead time gets attention because outside processing, rather than the machining, is frequently the constraint on the promised date.

*When the line counts as sourced.* Two conditions must both hold: the plugin's `supplier-quote-request` skill ran a sourcing event for this line, and the buyer recorded a decision. The price then comes from the awarded break, meaning the quantity break that the buyer awarded, in the selection record defined in `shared/contracts/supplier-bid.md`. The internal sheet cites the supplier, `bid_ref`, the bid date, `decided_by` and `decided_at`. The production lead time goes into the date check. Neither the supplier's name nor its price appears on the customer quote.

*Exceptions and their handling.*

| Situation | What quote-build does |
|---|---|
| No awarded break covers the quantity | Names the quantity and never interpolates |
| The MOQ (minimum order quantity) is above the quote quantity | Flags it on the line |
| The validity has expired | Flags it on the line |
| A bid exists with no selection record | Cites it as "a supplier quote, not awarded" |